A sample that is statistically valid, defensible and free of selection bias comes at a cost: it needs a complete listing of the population and can miss high-risk items. To draw one, gather every transaction subject to the control in the period, give each a sequential number, and let a random number generator choose, with equal probability for every item. Anthropic's finance plugin, in its `audit-support` skill for SOX 404 testing, calls this random selection and makes it the default for transaction-level controls with large populations.